**Q: How widely used is Warp? I'd like some numbers before I suggest it to my team, ideally including whether larger companies use it.**

Anthropic's Warp case study gives two measures of reach. It reported that Warp served 800K monthly developers through its agentic terminal, and that users at 56% of the Fortune 500 were on Warp. The second figure counts companies where Warp has users. The case study also named some of the engineering teams using the product: Ramp, Peloton and Docker. These are the figures as of that case study, which describes Warp as a North American startup building an agentic development environment on the Claude Platform.